**Q: My understanding is that once /demand-intake in claude-for-legal flags a demand as material, I have to answer every strategic question before moving on. Correct?**

No. When the strategic block is triggered, the /demand-intake skill of the litigation-legal plugin tells Claude to offer you three choices. **Answer now** walks the whole block, which takes about 5-7 minutes. **Answer partial** covers only the subset you feel prepared for. **Skip** proceeds with only the core block of eight questions.

Claude is also instructed to warn you plainly before you choose: the strategic block (leverage, BATNA, tone, privilege filters) is where most of the pre-writing value lives, and skipping it produces a thinner draft of the demand letter.